# The FINNY Connector for Claude: An Overview

FINNY is a connector listed in the Claude marketplace on claude.com. Its listing sums it up in one line: "Your FINNY campaigns, website visitor tracking, and prospect uploads in Claude." The connector is meant for people who use FINNY, and it lets them work with their FINNY account by asking for things in plain language.

Campaigns are one of the main things the connector covers. A FINNY user can bring up a list of their campaigns, ordered so that the newest appears first. Each entry carries three details: the campaign's status, the channels it uses and its launch date. When the user already knows what a campaign is called, they can search for it by name instead of reading down the list.

A single campaign can then be examined more closely. The connector reports results in the form that FINNY's own campaign page shows them. The figures include the people contacted or scheduled, along with messages sent, opens, replies, clicks and social connections. Rates are given in two breakdowns, one by channel and one by step, so a user can look at how a particular channel performed or at how a particular step of the campaign performed.

The connector also reaches FINNY's documentation. Users can run a search of the FINNY help center from Claude, and they can read the help articles in full.